# Troubleshooting: Test connection does not reach Google Cloud in Claude Desktop on 3P

**Applies to:** the in-app configuration window of Claude Desktop on 3P with the **Vertex AI** provider, which connects to Google Cloud's Agent Platform.

**Symptom: the result says that the app doesn't test this credential kind.** This is expected. **Test connection** sends a request only when **Credential kind** is **Cloud vendor profile** (a service-account key), in which case a short request goes to a model from the **Model list** through the app's Claude Code runtime. Every other kind sends nothing to Google Cloud.

**Symptom: the result names a credential helper error.** The helper executable failed. Google Cloud received no test request.

**Symptom: the result reads `Vertex auth cannot be probed from the main process.`** The device runs an earlier release, in which the button sends no test request for any credential kind.

**Symptom: no field is named Google OAuth.** Before Claude Desktop 19.28495.1, the names of those fields start with **Vertex OAuth**. The fields are also hidden when the credential kind is **Cloud vendor profile**.

**A check that works for every credential kind.** Send a real message through the connection:

1. Click **Apply Changes** in the configuration window.
2. Click **Save & Restart**, or **Relaunch now** when the changes are already saved.
3. For **Interactive sign-in** or **Workforce Identity**, wait for the relaunch, click **Sign in with Google Cloud**, and finish the sign-in.
4. Send a message. The connection is confirmed when Claude replies.